Even a single question for Claude sits inside square brackets in the Anthropic Rust SDK quickstart, since the request builder receives its messages as an array. The builder chain picks the model, sets max tokens to 1000, takes `[question]` and ends in `.build()`. One `use` statement supplies the four types that the quickstart program needs. The `question` value itself is a user turn produced by the constructor `MessageParam::user`.

```rust
use anthropic::{
    Client,
    types::messages::{MessageCreateParams, MessageParam, Model},
};

let question = MessageParam::user("What is geothermal heating?");
let params = MessageCreateParams::builder().model(Model::ClaudeOpus5_6).max_tokens(1000).messages([question]).build();
```